The Warp team advises keeping skills small and using progressive disclosure. In its view, a good skill file isn't large: it references resource files and scripts rather than dumping everything into the agent's context at once. Bundling a script with a skill is itself treated as a best practice, because the skill can point to that resource instead of the agent writing fresh code on every run.